In a CI pipeline for a real-time sports-scores app, one step should kick off an agent and capture its output. The author copied the command that he uses by hand, `ant beta:sessions connect <session-id>`, which attaches to a Claude Managed Agents session and follows it live.

That `ant` CLI command needs an interactive terminal, except when it runs with `--web`, which serves a viewer for a browser. Scripts should use `ant beta:sessions:events stream` to follow events and `ant beta:sessions:events send` to post them:

```sh
ant beta:sessions:events send --session-id "$SID" \
  --event '{type: user.message, content: [{type: text, text: "Summarize X"}]}'
```

`$SID` holds the session ID. The stream delivers only events emitted after it opens, so the script opens `ant beta:sessions:events stream --session-id "$SID"` first, gives it a moment to connect, and then sends. Application code that must react to `agent.tool_use` events or reconnect after drops should use an SDK.